Aisha builds flashcards for a language-learning app from a bulk run of Claude prompts. Her parser grabs the first piece of each reply's content and assumes it holds the answer, and a teammate reviewing the code flags that assumption.

The teammate is right. A succeeded result from the Message Batches API contains a message whose `content` is a list of blocks, each with a `type`. The Claude Cookbook batch processing example (October 8, 2024), whose requests use `claude-sonnet-5-5`, notes that the message can start with a thinking block. Code should therefore pick the text block by its type and never rely on position. With the Anthropic Python SDK:

```python
import anthropic

client = anthropic.Anthropic()
for result in client.beta.messages.batches.results(batch_id):
    if result.result.type == "succeeded":
        text = next(b.text for b in result.result.message.content if b.type == "text")
        print(text)
```

The `next(...)` expression returns the first block whose `type` is `"text"`.